**Iteration log: what to write when three rounds go flat**

This sample log comes from a `/claude-api hillclimb` run, the loop that improves a Claude-powered app by running a fixed eval, reading failures, changing the codebase and running again. The app and counts are illustrative.

*Rounds 6 to 8.* Each round added content to the system prompt of a travel-booking assistant. The test score stayed inside the noise band all three times, which is the signal to stop iterating content and spend one round categorizing.

*Round 9, categorization.* A fresh analyzer subagent sorted every remaining train-split failure by root cause, and the bucket counts went into `v9/change.md` in place of a content diff. This kind of round exposes two patterns that the per-round analyzer cannot see: a long tail of small failure buckets, and grader drift in the middle of a run. The counts showed the first.

*Why earlier rounds missed it.* Every round, the analyzer hunted for the single behavior that most often costs the grade. Working worst bucket first, it never got down to the many topics that lose only one or two cases apiece. A one-shot breadth pass is the remedy.

*Condition check.* There are a dozen dimensions (baggage rules, pet travel, seat upgrades and so on). None contributes more than 2 failures, and the prompt covers none of them. When those conditions hold, one breadth-pass round covers more ground than ten rounds of the serial loop.

*Round 10, breadth pass.* Minimal coverage was drafted in parallel for every uncovered dimension and applied all at once. The log marks this as a deliberate exception to the one-change-per-round rule.